`azp` carries the calling identity's client ID in v2.0 Microsoft Entra tokens and is absent from v1.0 tokens, which put that client ID in `appid`. The two claims never appear in the same token. In Workload Identity Federation for the Claude API, a federation rule that matches on a claim the token lacks never passes. A rule matching on `azp` therefore always fails against a v1.0 token, and such a rule needs `appid` instead.